Someone browsing the Claude plugin marketplace can tell from a listing's developer tier field whether Anthropic has verified the identity of the developer behind that plugin. The listing for the Codetenet plugin, which names Kasadara Technology Solutions as its maker, shows such a tier. For plugins whose developers have had their identity verified by Anthropic, the tier reads Verified.